On Amazon Bedrock, the execution identity of a Claude Managed Agents (beta) session is an AWS IAM role that the session runs as. To learn which role that is, a client reads the string `role_arn`, which gives the role's ARN and sits beside `type: "aws_role"`. The response object carrying these two fields is `BetaManagedAgentsAWSRoleExecutionIdentity`, the single member of `BetaManagedAgentsBedrockExecutionIdentity`.

```
BetaManagedAgentsBedrockExecutionIdentity = BetaManagedAgentsAWSRoleExecutionIdentity
```